**Q: If the model sends back broken JSON, `parseIntent` in the Zoom plugin's Team Chat bot sample falls back to plain text rather than throwing. Have I read that correctly?**

Yes. The function, from the Zoom plugin in Anthropic's knowledge-work-plugins repository, wraps its parsing in a try/catch:

```javascript
function parseIntent(llmResponse) {
  try {
    // Check if response is JSON
    if (llmResponse.trim().startsWith('{')) {
      const intent = JSON.parse(llmResponse);
      return intent;
    }
  } catch (e) {
    // Not JSON, regular text response
  }

  return { type: 'text_response', message: llmResponse };
}
```

A reply from the language model is treated as structured intent when its trimmed text starts with `{`, and it is then passed to `JSON.parse`. If the reply is not JSON, or if parsing fails, the function returns `{ type: 'text_response', message: llmResponse }`. A reply that places other words before the opening brace never reaches `JSON.parse` and takes the same fallback.